Follow a single read of stored data protected by your key: Anthropic asks your key management service (KMS) to unwrap a data key, and that data key decrypts the data. A write also involves a call to your KMS. The data keys live at Anthropic and act on the data, while your key acts on the data keys. This two-layer arrangement is called envelope encryption, and it is how customer-managed encryption keys (CMEK) protect data at Anthropic.